**Create Skill on Microsoft Foundry**

Microsoft Foundry serves Claude's Create Skill endpoint at `https://$ANTHROPIC_FOUNDRY_RESOURCE.services.ai.azure.com/anthropic/v1/skills`. The request is a multipart POST with the Skill's files in `files[]` and the header `anthropic-version: 2026-10-21`. Authentication uses an `api-key` header holding `$ANTHROPIC_FOUNDRY_API_KEY`, where the Claude API example uses `Authorization: Bearer`.

```bash
curl https://$ANTHROPIC_FOUNDRY_RESOURCE.services.ai.azure.com/anthropic/v1/skills \
    -H 'Content-Type: multipart/form-data' \
    -H 'anthropic-version: 2026-10-21' \
    -H "api-key: $ANTHROPIC_FOUNDRY_API_KEY" \
    -F 'files[]=@/path/to/file'
```